**What IDs are valid for `environment_id` in Claude Tag, and what errors should my script handle?**

Two kinds are valid: an active environment's ID, prefixed `env_`, and a self-hosted runner pool's ID, prefixed `ccpool_`. The setting determines where sessions run. In the Claude Tag API (beta, Claude Enterprise only), handle these failures:

- `404`: your organization doesn't have that environment or pool.
- `400`: the environment is archived.

A restricted pool follows separate rules, so don't assume that it behaves like other pools. For inheritance, the nearest level's value applies, checking the channel first, then its workspace, then the organization's Slack defaults. With no value at any level, `environment_id` is `null`.